A statement about a relative can be affirmed, negated or hedged. "Father may have had Huntington's." moves all three assertion axes off default: presence `possible`, temporality `historical`, experiencer `family_member`. "No family history of early CAD." moves two, giving `absent`, `current`, `family_member`. "Mother with breast cancer." moves only the experiencer, giving `present`, `current`, `family_member`. These codings come from the example table of clinical-note-extract, a skill in the healthcare plugin of Anthropic's anthropics/healthcare repository.